**Q: I figured `organization_id` has one format everywhere in the Compliance API. Can I use it as a shared key across my settings, chat, and project tables?**

Not as it comes, because the field has two forms. In the effective organization settings response, the top-level `organization_id` is the organization's bare UUID:

```json
"organization_id": "91012d09-e48b-438e-a489-1bebfd8fa6f9"
```

That value equals `uuid` in the organizations list (`GET /v1/compliance/organizations`), so settings join directly to that list. On Activity Feed, chat, and project records, `organization_id` carries the `org_`-prefixed form instead. A plain equality join between your settings table and your chat or project tables would be comparing two different identifier formats, so store the two forms separately and track which one each table uses.